# Design note: narrow Go interfaces over Anthropic's beta organization resources

**Context.** An internal admin dashboard uses the Anthropic Go SDK (`anthropic-sdk-go`). It shows activity for connectors, plugins, skills and artifacts, and it has one screen for the organization's compliance settings. We want small interfaces so that tests can substitute fakes.

**Analytics needs one method per resource.** Summaries, Users, Apps.Chat.Projects, Projects, Connectors, Plugins, Skills, Artifacts, Usage, Cost, UsageReport, UserUsageReport and CostReport all live under `client.Beta.Organization.Analytics`. Each exposes only `List`, a GET below /v1/organizations/analytics/. Our four panels can therefore share one generic interface of our own, where `P` is the params type and `T` is the item type.

```go
type activityLister[P, T any] interface {
	List(ctx context.Context, query P) (*pagination.PageCursor[T], error)
}
```

The panels map as follows, with all types in the `anthropic` package:

- **Connectors:** `BetaOrganizationAnalyticsConnectorListParams` in, `BetaAnalyticsConnectorActivity` out, at /v1/organizations/analytics/connectors.
- **Plugins:** `BetaOrganizationAnalyticsPluginListParams` in, `BetaAnalyticsPluginActivity` out, at /v1/organizations/analytics/plugins.
- **Skills:** `BetaOrganizationAnalyticsSkillListParams` in, `BetaAnalyticsSkillActivity` out, at /v1/organizations/analytics/skills.
- **Artifacts:** `BetaOrganizationAnalyticsArtifactListParams` in, `BetaAnalyticsArtifactActivity` out, at /v1/organizations/analytics/artifacts.

**Compliance settings need a read and a write.** `client.Beta.Organization.ComplianceSettings` has `Get`, which sends GET /v1/organizations/compliance_settings, and `Update`, which sends POST to that path.

```go
type complianceStore interface {
	Get(ctx context.Context, query anthropic.BetaOrganizationComplianceSettingGetParams) (*anthropic.BetaComplianceSettings, error)
	Update(ctx context.Context, params anthropic.BetaOrganizationComplianceSettingUpdateParams) (*anthropic.BetaComplianceSettings, error)
}
```

Since both methods return `*anthropic.BetaComplianceSettings`, one rendering function can display either result. All of these methods sit under `client.Beta`, so the thin adapters that implement our interfaces will live in a single package.